**The cobrowse-sdk skill's API reference in the Zoom plugin**

`references/api-official.md` is a file in the `cobrowse-sdk` skill of the Zoom plugin, a partner-built Claude plugin kept in Anthropic's `knowledge-work-plugins` GitHub repository. Titled "Cobrowse SDK - API Reference", the file documents four parts of the Zoom Cobrowse SDK: how it is initialized, which config options it accepts, which methods it offers and which events it emits. Its full path is `partner-built/zoom-plugin/skills/cobrowse-sdk/references/api-official.md`, and its code examples are written in JavaScript.